`handle_item()` on `EnvironmentWorker` services one already-claimed work item, which makes it a valid entrypoint for a container dedicated to a single Claude Managed Agents self-hosted session. The `ant` CLI offers the other valid entrypoint, `ant beta:worker run`. They are not interchangeable in every case: a session that attaches memory stores must use the SDK form, `EnvironmentWorker(...).handle_item()` in Python (`handleItem()` in TypeScript, `HandleItem()` in Go), because the CLI worker does not mount stores.